The Claude Code iMessage plugin cannot tapback, edit or thread messages. It sends through AppleScript, which can send messages but cannot perform those three actions, since they require Apple's private API. For users who need them, the plugin's README suggests looking at BlueBubbles (https://bluebubbles.app) and notes that it requires disabling SIP.